**Q: My sister gifted me a Claude plan. I had my own paid plan before that. If I cancel now and then change my mind and resubscribe before the gift runs out, everything goes back to how it was, right?**

Not entirely. When you cancel a gifted Claude plan, you keep it until the gift's end date, and after that your account moves to the Free plan. Resubscribing before that date doesn't change when the gift ends: it still finishes on the same day. The part that doesn't come back is your earlier subscription. The paid plan you had before the gift won't restart, even though you resubscribed in time.